**What separates `body_mismatch` from `variant_fields_present`? Both sound like "your request is wrong."**

Both are reasons that a Claude API fallback credit retry (beta) went uncredited, and both can be repaired by editing the retry within 5 minutes of the refusal. The edits differ.

`body_mismatch` compares the retry with the refused request. A field, a message or a beta isn't the same. Put back what changed, or leave out the assistant message that you added. Key order and whitespace are never the cause, because the API compares parsed requests.

`variant_fields_present` concerns the fallback model, which doesn't accept some of the settings. Remove the fields that `remove_to_redeem` names, then send the retry again with the token.